**A paging mistake MCP clients must avoid**

Stopping a paging loop because the cursor has zero characters is prohibited for Model Context Protocol (MCP) clients. Reading such a cursor as "no more results" falls under a MUST NOT that the specification revision dated 2026-07-28 spelled out (PR #1942). The reason is that MCP pagination counts the empty string as a valid cursor value.